**After adding a strict tool to a Claude API request that already had a JSON schema, my code sometimes finds no JSON text in the response. Are the two features incompatible?**

They are compatible. JSON outputs (`output_config.format`, which sets the format of Claude's response) and strict tool use (`strict: true`, which guarantees schema validation on tool names and inputs) work independently or together in the same request.

What changed is that Claude now has two ways to proceed. It might call the tool first, which produces a `tool_use` block, or it might respond with the JSON, which arrives in a `text` block. Code that assumes a text block will miss the first case. Check the type of each content block, and parse JSON only from `text` blocks.